Every night, a hotel chain's booking assistant runs a terminal command that sends guest questions to Claude, and lately the replies ignore part of the input. The developer had started wrapping the command in `echo` statements to guess what was leaving the machine.

The `ant` CLI, the command-line tool for the Claude API, can show this directly. Its global `--debug` flag can be added to any command, and it prints the exact HTTP request and response, both headers and body, to stderr. API keys are redacted in that output.

```bash
ant --debug messages create \
  --model claude-opus-5-6 \
  --max-tokens 1024 \
  --message '{role: user, content: [{type: text, text: "Is late checkout available?"}]}'
```

Because the body is included, the developer can compare what the flags produced with what was intended, then read the API's reply as it came back.